**Q: I heard the MCP Inspector comes with sample servers, but my catalog is empty. I started with the TUI. Will opening the web client fill it in?**

It won't. What a new catalog (the MCP Inspector's writable server list) contains depends on the client that creates it. The web backend adds sample servers, while the CLI and TUI write an empty list, since they are non-interactive or list-driven and samples would be noise:

```json
{ "mcpServers": {} }
```

In every client, seeding occurs only when the catalog file does not exist yet. Your TUI session already created the file, so the web client won't seed it afterward. A read-only file passed with `--config` is never seeded at all.